For Claude Desktop on 3P to ask a user for a Microsoft account the first time it opens, a Microsoft Foundry deployment needs the Entra ID tenant ID and client ID set, along with `inferenceCredentialKind` at the value `interactive`. Under those conditions the user gets a page with a button that begins authentication against `login.microsoftonline.com`, and the value of `inferenceFoundryAuthFlow` decides what follows the click. That first-launch page is labeled **Sign in with Microsoft**.